Who handles integration, testing and project conventions is what separates two kinds of AI coding tools. When the tool only proposes single functions or snippets from the immediate context, that work stays with the developer; Anthropic calls these traditional AI coding tools. When the tool grasps the whole project, plans an approach, runs the complete workflow on its own and hands back a tested, integrated feature matching established patterns, it is an agentic coding tool. The distinction comes from the FAQ of Anthropic's claude.com article on the benefits of agentic coding.